# Questions about stop reasons in the streaming TypeScript tool runner

These answers concern the beta tool runner in the Claude TypeScript SDK, created by `client.beta.messages.toolRunner` with `stream: true`.

**Where in the code is a turn's stop reason available?**
The runner is read with nested loops. The outer one receives a stream for each iteration and the inner one receives that stream's events. Between them, `finalMessage()` supplies the complete message.

```typescript
for await (const messageStream of runner) {
  for await (const event of messageStream) {
    // display events
  }
  const message = await messageStream.finalMessage();
  const hasToolUse = message.content.some((b) => b.type === "tool_use");
  if (hasToolUse && message.stop_reason === "end_turn") break;
}
```

**Why check it at all?**
SDK versions below 0.121.0 go ahead with a turn's tools even when the turn ended badly. The cases to look for are `refusal`, `schema_enforcement_failed`, and `max_tokens` on a message containing a `tool_use` block.

**Why does the snippet break on `end_turn` when a tool call exists?**
Following a model fallback, the refused model's `tool_use` block can remain in a message whose stop reason is `end_turn`. Breaking prevents that leftover call from executing.

**Should `pause_turn` halt the loop?**
No. Starting with `@anthropic-ai/sdk` 0.121.0, the runner resumes a paused turn without application code. A check on tool-call turns should allow `pause_turn` through, just like `tool_use`.

**What happens if a text-only reply reaches `max_tokens`?**
With no tool call involved, the loop simply ends. The runner's final message contains the text as far as it got.